**Writing a Ruby `rescue` for 402s and 403s from Claude. What are the classes called, and do other languages match?**

In the Anthropic Ruby SDK, rescue `Anthropic::Errors::PaymentRequiredError` for a `402` and `Anthropic::Errors::PermissionDeniedError` for a `403`. These catch, among other things, refusals from Claude Platform OAuth linked billing (beta). The names differ across SDKs:

| SDK | `402` | `403` |
| --- | --- | --- |
| Default names | `PaymentRequiredError` | `PermissionDeniedError` |
| Java, PHP | `PaymentRequiredException` | `PermissionDeniedException` |
| C# | `AnthropicPaymentRequiredException` | `AnthropicForbiddenException` |
| Go | `*anthropic.Error` | `*anthropic.Error` |

A class covers every error with its status, so read the error code afterward to learn which refusal you got. In Go, check `StatusCode` first.